Financial professionals who need institutional-grade research and analysis are the users that one Claude Marketplace plugin says it was built for. The plugin is S&P Global, and this description of its audience is the listing's own claim. The same listing describes that research as grounded in the data that moves markets.